# Worked example: authenticating with the Zoom Windows Meeting SDK

A C++ app that calls `SDKAuth` and then only waits can time out without ever seeing a result. The Zoom plugin's Windows message loop guide (in anthropics/knowledge-work-plugins) says authentication timeouts are usually caused by a missing message loop, the code that pulls Windows messages from the queue and dispatches them. Its example solves the problem in two parts.

First comes a listener. It derives from `IAuthServiceEvent`, overrides `onAuthenticationReturn(AuthResult ret)`, and raises a flag on `AUTHRET_SUCCESS`. The class must also implement the interface's other required methods.

```cpp
class MyAuthListener : public IAuthServiceEvent {
public:
    void onAuthenticationReturn(AuthResult ret) override {
        std::cout << "Auth callback received!" << std::endl;
        if (ret == AUTHRET_SUCCESS) {
            g_authenticated = true;
        }
    }
    // ... other required methods ...
};
```

Second comes the function that registers the listener with `SetEvent`, places the JWT in `AuthContext.jwt_token`, and gives up at once if `SDKAuth` does not return `SDKERR_SUCCESS`. Otherwise it pumps messages until the flag is set, stopping after 30 seconds and sleeping 100 milliseconds per pass to keep the CPU from spinning.

```cpp
bool AuthenticateWithMessageLoop(IAuthService* authService, const wchar_t* jwt) {
    authService->SetEvent(new MyAuthListener());

    AuthContext context;
    context.jwt_token = jwt;

    if (authService->SDKAuth(context) != SDKERR_SUCCESS) {
        return false;
    }

    auto startTime = std::chrono::steady_clock::now();
    while (!g_authenticated && !g_exit) {
        MSG msg;
        while (PeekMessage(&msg, NULL, 0, 0, PM_REMOVE)) {
            TranslateMessage(&msg);
            DispatchMessage(&msg);
        }

        auto elapsed = std::chrono::duration_cast<std::chrono::seconds>(
            std::chrono::steady_clock::now() - startTime).count();
        if (elapsed >= 30) {
            std::cerr << "Authentication timeout" << std::endl;
            return false;
        }

        std::this_thread::sleep_for(std::chrono::milliseconds(100));
    }

    return g_authenticated;
}
```

The guide calls this message processing not optional: the SDK will not work without it. It also advises testing callbacks to verify that the loop is working.